**Authorization server discovery in MCP**

Authorization server discovery is the step in Model Context Protocol (MCP) authorization, version 2026-07-28, where the client picks an authorization server and fetches its metadata. The metadata can be at an OAuth 2.0 Authorization Server Metadata (RFC 8414) URL or at an OpenID Connect Discovery URL. MCP clients must support both and must try the URLs in the order that the MCP specification defines. The step belongs to the OAuth flow for HTTP-based transports.